**TLS verification for Go tools behind a custom proxy on macOS**

When Claude Code is used with a custom MITM (man-in-the-middle) proxy through `httpProxyPort`, programs written in Go, such as `terraform`, `gcloud` and `gh`, can be allowed to verify TLS certificates by means of a sandbox setting. That option exists only on macOS. Its name is `sandbox.enableWeakerNetworkIsolation`, and it arrived in Claude Code 2.1.69.